**I upgraded to Python SDK 2.16.0 and let the tool runner handle my Claude Managed Agents custom tools. I figured approvals were now automatic, but a call marked `ask` just sits there. What's missing?**

The confirmation, which has to come from your application. Tool runners and environment workers in Python SDK 2.16.0, TypeScript SDK 1.16.0, Go SDK 2.17.0 and later act on each custom tool call's permission outcome, but they don't approve calls on your behalf. For any call in the Managed Agents beta whose `evaluated_permission` is `ask`, your code sends a `user.tool_confirmation` event with the call's event ID in `tool_use_id` and `result` set to `"allow"` or `"deny"`. The session continues once all blocking calls are resolved.